**I assumed I'd need to stand up a webhook endpoint so Claude Tag hears about GitHub activity. Where should I host it?**

You don't need to host one. Services connected to Claude Tag deliver their events, GitHub activity included, straight to Anthropic, which leaves no inbound listener for your organization to set up. The network work that may fall to you concerns the requests Claude makes to your services. If sessions run in an Anthropic-hosted environment and a service filters by source IP, as a GitHub organization with an IP allow list does, Anthropic's outbound IP addresses have to be added to that allowlist.